# Planning guide: one model retirement, several platforms

Teams can run scheduled deployments (cron-triggered agent sessions in Claude Managed Agents) on the Claude API, Claude Platform on AWS, and Claude Models on Google Cloud (Anthropic managed). The feature is in beta for all models through the Managed Agents API and needs the header `managed-agents-2026-04-01`. A model retirement does not look the same everywhere.

**Where to look for the model.** Check three places: the agent version that the deployment runs, its advisor, and any agent it lists.

**The general outcome.** Once one of these uses a retired model, the next scheduled trigger fails, a run with `error.type: "unknown_error"` is recorded, and the deployment pauses.

**The outcome on Claude Platform on AWS.** The deployment remains active, and every scheduled trigger adds a `session_creation_rejected_error` run until steps 1 and 2 below are complete. That error has another cause that also leaves a deployment unpaused: the deployment enables async tools and a run's session can't use them. If that keeps happening, update the deployment to turn async tools off.

**The move.** These steps work for a retiring model as well as a retired one:

1. Make the agent changes that the model retirement requires. For an archived subagent, which follows the same procedure, remove or replace the subagent.
2. Update the deployment with the same agent ID in `agent` (C# and Go: `Agent`).
3. If the deployment is paused, unpause it.

Steps 2 and 3 in the Python SDK, for an agent with ID `agent_01ghi789`:

```python
client.beta.deployments.update(deployment.id, agent="agent_01ghi789")
client.beta.deployments.unpause(deployment.id)
```